A marketing agency's app already asks Claude for slide decks using Anthropic's ready-made PowerPoint package. Now the agency has its own bundle of brand rules to upload, and the developer is sketching a second code path to handle it.

One path is enough. Both packages are Agent Skills, folders of instructions, scripts, and resources, and the Messages API treats Anthropic Skills and custom Skills alike. Each kind requires the code execution tool, runs in the same execution environment, and uses the same `container` structure. The entries in the `skills` list share their fields, shown here in Python:

```python
{"type": "anthropic", "skill_id": "pptx", "version": "latest"}
{"type": "custom", "skill_id": "skill_01AbCdEfGhIjKlMnOpQrStUv", "version": "latest"}
```

What differs is origin and management. Anthropic builds and maintains its own Skills, while the agency uploads and manages custom ones through the Skills API.